A markdown review of a pull request's code quality, potential bugs and performance issues is what one sample workflow asks Claude Code to write. The job starts on `opened` and `synchronize` events of `pull_request`, uses an `ubuntu-latest` runner, and fetches the repository through `actions/checkout@v6` with `fetch-depth: 0`. This is the PR code review example from the README of the Claude Code Base Action, and its review step, identified as `code-review`, follows the checkout:

```yaml
- name: Run Code Review with Claude
  id: code-review
  uses: anthropics/claude-code-base-action@beta
  with:
    prompt: "Review the PR changes. Focus on code quality, potential bugs, and performance issues. Suggest improvements where appropriate. Write your review as markdown text."
    claude_args: '--allowedTools "Bash(git diff --name-only HEAD~1),Bash(git diff HEAD~1),Read,Glob,Grep,Write"'
    anthropic_api_key: ${{ secrets.ANTHROPIC_API_KEY }}
```